With a 30-second `timeout` in the Anthropic TypeScript SDK, a Claude API call can take well over 30 seconds to fail. The limit is per attempt, and a timed-out attempt is retried, twice by default, so three attempts may each use their full time. Only when the final one also exceeds the limit does your code see an exception. Checks for `APIConnectionError` match it, because the class thrown is its subclass `APIConnectionTimeoutError`.

```typescript
const client = new Anthropic({ timeout: 30 * 1000 });
```